**What a successful `--rewind-files` run does**

The Claude Code CLI command below restores files to a checkpoint, which is a prompt that started a turn in the session, identified by its user message's UUID.

```bash
CLAUDE_CODE_ENABLE_SDK_FILE_CHECKPOINTING=true claude -p --resume <session-id> --rewind-files <checkpoint-uuid>
```

If the rewind succeeds, the command prints `Files rewound to state at message <checkpoint-uuid>` and then exits. It sends no prompt to the resumed session.